Step 12, "Connector options," is the last numbered step of the Claude for Manufacturing `onboarding` skill. It runs once, after the gaps list of missing setup items. It covers every system the plant named in Step 1 that is not one of the four supported connectors: Microsoft 365, Oracle NetSuite, Infor M3 and Autodesk Fusion. The result is one table with the columns System, What exists, Route and Next step. The procedure is set out in `reference/connector-options.md`.